**Starting the day on a laptop**

Noor is a backend developer in her first week at a travel startup. Her company identity works with AWS single sign-on, she has no API key, and she wants to run Claude Code on her laptop against the company's AWS-billed workspace.

Claude Code on Claude Platform on AWS, the Anthropic-operated Claude API with AWS authentication, can use SigV4, which signs each request with AWS credentials. For local use, Noor logs in with the AWS CLI before she starts Claude Code:

```bash
aws sso login --profile my-profile
export AWS_PROFILE=my-profile
```

She replaces `my-profile` with her own SSO profile name. The order matters: login comes first, then `claude`. SSO is only one option, since any method that produces credentials in the standard locations works, such as environment variables or `~/.aws/credentials`. Her shell also needs the routing variables, including `CLAUDE_CODE_USE_ANTHROPIC_AWS=1` and `ANTHROPIC_AWS_WORKSPACE_ID`.